After three days on a billing migration, Farid reopened his Claude Code conversation and wondered how much of it Claude was working from. The conversation had grown long, and earlier parts had been condensed into a summary along the way.

When Claude Code loads a session from its transcript, for example with `claude --continue`, it restores the conversation history: the messages, the tool calls, and their results.

The condensing Farid saw is compaction, and it shapes what Claude continues with. For a compacted session, that is three things: the last compaction's summary, the messages that compaction left unsummarized, and every message since. His exchanges after the most recent compaction therefore carry over as messages, while the summarized part carries over as the summary. If he needs a detail from that summarized part, he can state it again.